**Why a Claude Code session at None still reaches GitHub**

Setting your own Claude Code cloud environment's network access to **None** doesn't stop its sessions from reaching GitHub or using the MCP connectors you enabled. The level governs only traffic on the session's network, and these two take other paths: a separate proxy carries GitHub requests, and Anthropic's servers carry connector traffic. The connector behavior holds for your own environments, while an organization-shared environment at **None** can start sessions without connectors whose hosts aren't listed. To limit which tools Claude can reach, turn off the connectors you don't need.